**Choosing a model for document answers with citations**

A developer who wants Claude to cite documents in its answers does not have to hunt for a special model. Any current Claude model will do, because every one of them supports the Claude API's citations feature. For a starting point that matches published example code, `claude-sonnet-5-5` is the model ID used throughout the Claude Cookbook's Python notebook on citations, where it is stored as `MODEL = "claude-sonnet-5-5"` and passed to `client.messages.create` as `model=MODEL`.